**The DNS TXT record for Claude for Government domain verification**

The DNS TXT record is the value that Claude for Government shows a tenant administrator after a domain is claimed, to be published on that domain. DNS changes take time to propagate, so verification may not succeed on the first attempt, and the administrator should try again shortly. The record is not a temporary item to clean up after verification. It should stay in place for as long as the agency is using Claude for Government.